**Worked example: tracing a 4-minute test run through an async tool loop**

This trace follows Anthropic's example Python loop for async tools on the Claude Messages API. The agent has a slow `run_tests` tool, a quick tool that reads files, and the `wait` tool, which Claude calls when it needs a result before doing more.

**Response 1: Claude calls `run_tests`.** The loop launches the tests and immediately returns a `tool_result` with `status: "running"`.

**Response 2: Claude calls the file reader.** The tests are still going, but the loop answers at once with a final result. Had the tests already finished, their late result would travel in this message too.

**Response 3: Claude calls `wait` and the file reader together.** Both get answers right away. Holding `wait` would postpone the file reader's first result.

**Response 4: Claude calls `wait` alone.** A call is running, so the loop leaves `wait` unanswered. When the tests finish, or the time limit passes, it sends one message with the wait answer and the late results. A lone `wait` with nothing running would have been answered immediately.

**Alternative response 4: Claude ends its turn.** This is Claude's second way of waiting, and the loop doesn't quit on it. It allows up to 30 minutes for a running call to finish, then sends the late results. It ends if nothing finishes in that time.

**Response 5: Claude reports the failing test and ends its turn.** No call is running, so the loop ends. A response cut off by `max_tokens` would also end the loop, but that response would be left out of `messages`.